When an Anthropic federation rule's `oid` match fails even though Azure returned a token, check which managed identity the token describes. On a resource with several user-assigned identities and an enabled system-assigned identity, a request that names no identity silently gets the system-assigned one, whose object ID the Claude API rule does not match. Without a system-assigned identity, the symptom differs: the token request itself fails as soon as a second user-assigned identity is attached. Prevent both by passing `client_id=<IDENTITY_CLIENT_ID>`, which Azure recommends always specifying.